**How can I tell whether Anthropic is refusing my proxy's certificate? This is an MCP tunnel on Claude Platform.**

Read the proxy's logs and search for this message:

```
tls handshake failed
```

The proxy writes it when Anthropic rejects the proxy's certificate during inner TLS, the TLS connection from Anthropic to your proxy. In MCP tunnels (research preview), that is the second of three layers where a request can fail. It comes after the outbound connection to the tunnel edge and before routing and IP validation toward the upstream MCP server.

Once you see the message, inspect the server certificate's expiry, its Subject Alternative Name (it must match `*.<tunnel-domain>`), and whether the signing CA is registered with Anthropic for this tunnel.